**We normally isolate workloads by workspace. Can our PHI traffic live in its own workspace inside the same organization that has Enterprise Frontier Safeguards?**

Workspace isolation isn't enough here. When you confirm in the Verification Portal that an organization doesn't process protected health information (PHI), Anthropic keeps a no-PHI record, and it applies to the entire organization. PHI has to stay out of all of its workspaces, including ones where Enterprise Frontier Safeguards (EFS, in beta) is off.

An organization with that record also can't turn on HIPAA readiness. On Claude Platform, the right layout is to run the PHI workloads in a different organization, one that doesn't get EFS.